Claude Marketplace partners are the companies that offer their solutions through the Claude Marketplace, which features Claude-powered tools for enterprise customers. Anthropic describes the partners it wants this way: "We're looking for companies building Claude-powered products designed for the security, scale, and compliance needs of enterprise customers." The description names two traits, a product powered by Claude and a design suited to those three enterprise needs.